A student has just installed a plugin and immediately tries to turn its warnings on and off, but nothing is offered to choose from. He suspects the installation failed.

With the hookify plugin from Anthropic's anthropics/claude-plugins-official repository, the likely explanation is simpler: he has not made any rules yet. The configure command only toggles rules that already exist, and it looks for them as files matching `.claude/hookify.*.local.md`. When it finds none, it tells Claude to reply:

```
No hookify rules configured yet. Use `/hookify` to create your first rule.
```

The fix is to create a rule with the main command, for example:

```bash
/hookify Warn me when I use rm -rf commands
```

That creates `.claude/hookify.warn-rm.local.md`, and the configure command then has a rule to list.